**Reading before writing**

"Reading before writing" is a pattern for Claude agents that perform file operations. It says that before Claude modifies any file, it needs to read that file and understand its current contents. The rule may seem obvious, but developers building agents with the Claude API should always follow it. It applies environment inspection, the principle that Claude must observe its working environment, to files.